**Q: Fresh install of the SDK for Claude on Amazon Bedrock (`bedrock-runtime`), so surely it handles the user profile ID on its own?**

Not necessarily. If you installed with the commands from the Bedrock SDK install instructions, you might have an earlier version, however recently you ran them. An earlier version leaves the request unattributed to the end customer unless you add `user_profile_id` to the request body yourself. In Python that's done with `extra_body`.

Amazon Bedrock doesn't read the `anthropic-user-profile-id` header, and you shouldn't rely on an error to reveal the problem. The latest `AnthropicBedrock` client takes the ID directly, but check which models need an earlier SDK version before you upgrade. Leave the ID out of Claude Opus 4.1 requests, where it can cause a `400`, and out of batch inference jobs.